The only lawyer at a small cosmetics company is asked when she acts against copycats. She answers, "we send letters when it's a real problem," and expects the setup conversation to move on.

In the ip-legal plugin of Anthropic's claude-for-legal repository, it is not meant to. The cold-start-interview skill, which records the user's enforcement posture in a practice profile, tells Claude not to write a generic posture, and it uses that very sentence as its example of a generic answer. Claude is to push gently for the concrete trigger, with wording such as: "Give me the trigger. When you see an Instagram account using a near-identical mark on unrelated goods, what do you do?"

The plugin is built to learn the user's own enforcement posture, portfolio and approval matrix, not a generic one. A specific scenario gets the lawyer to state the point at which she actually acts.